`user_id` on the Claude Compliance API's `claude_code_credential_revoked` activity is an optional field, set when a revocation targeted every Claude Code credential minted for one user. Its value is the user's tagged account ID, such as "user_01HX...". That is the only form the revocation API accepts, so the field never contains an email address and can be joined against the account identifiers found in other activities from `GET /v1/compliance/activities`.